**Why can't one request point a Bundle at the repository that took an old name?**

The API reads the lone old name as a stale reference. When a Claude Tag Bundle's `acme/api` has become `acme/api-v1` and a different repository is now `acme/api`, sending just `acme/api` yields `repository_renamed`, and sending just `acme/api-v1` leaves everything as it was. Send these bodies in order instead:

```json
{"repositories": ["acme/api", "acme/api-v1"]}
```

```json
{"repositories": ["acme/api"]}
```

The first grants write access to both, and the second keeps only the new repository. Both are Update Bundle Repositories requests in the Claude Tag API (beta, Claude Enterprise organizations only).